**Decision Guide: Does a Question Fit MAIA?**

MAIA is a geospatial research engine available to Claude users through a connector. Three checks help show whether a question suits it.

**Is the question about places in the United States?** That is MAIA's stated scope. The field that the question comes from is not restricted.

**Does it match a kind of answer that MAIA gives?** MAIA's marketplace listing names these:

- which places or properties meet a set of criteria
- who owns those places or properties
- what is near them
- how many there are in an area
- a list of them, with contacts or other details that MAIA researches row by row

**Does it depend on data that MAIA can include?** The possible categories are parcels, owners, zoning, buildings, contacts, businesses and points of interest, schools, roads and land use. MAIA's agent is also able to find and add suitable public map layers.

If the question passes these checks, the MAIA connector for Claude provides 20 tools for the work: `create_project`, `get_project`, `list_projects`, `project_schema`, `query_project`, `find_county`, `add_county_of_choice`, `get_run`, `stop_run`, `approve_step`, `respond`, `send_message`, `get_upload_link`, `import_rows`, `get_import`, `save_skill`, `list_skills`, `save_to_maia_memory`, `maia_guide` and `search_docs`.